A communications officer at a shipping firm has to present a month of Taiwan news to her directors. She wants to know whether a news connector for Claude has tools for presenting material as well as finding it.

The tool list of the CNA TAIWAN NEWS connector (中央社新聞) includes four render tools, each starting with `render-`:

```
render-brief
render-knowledge-graph
render-newspaper
render-timeline
```

Their names point to a brief, a knowledge graph, a newspaper and a timeline. The Claude marketplace listing supplies only the names and does not describe their output. They sit in the same connector as the news, photo, video and fact-check tools, which gives Claude direct access to the proprietary database of Taiwan's CNA. Using it requires an active account.